**Q: I keep seeing "Global Premier Partner" attached to firms that work with Anthropic. I assumed it was an entry-level label that any reseller could get. Is that right?**

No, it is the opposite. Global Premier Partner is the top tier of the Claude Partner Network, Anthropic's network of partner companies. The tier requires 1,000 certified practitioners. HCLTech is one example: Anthropic announced on October 21, 2026 that it was partnering with HCLTech and that the company was becoming a Global Premier Partner. That announcement described Global Premier as the top tier and gave the figure of 1,000 certified practitioners as its requirement.